# Troubleshooting failures behind the self-hosted Agent Proxy

These entries cover Claude Code sessions in a self-hosted environment that uses the self-hosted Agent Proxy (public beta), the proxy you run between sessions and the services they call.

**Requests fail with a 403 or a 503.** One cause is that your organization's compliance settings block the proxy. In that case, contact your Anthropic account team.

**Sessions began failing after an Agent Proxy key was issued, even on runners that don't use the proxy.** Check the Claude Code version. As soon as an environment has the key, any of its sessions on an outdated Claude Code can fail. All of the environment's runners should be updated before the key is issued.

**A database client can't connect.** The runner's egress rule, which limits what the runner can reach, blocks programs that connect without the proxy. Database clients fall in this group, as do tools that ignore the session's proxy settings.

**One tool fails certificate checks.** The proxy decrypts HTTPS with its own certificate authority. A tool that keeps a separate trust store needs the proxy's CAs added to it.

**A Google Cloud client library or a WebSocket connection fails.** gRPC clients fail through the proxy, including some Google Cloud client libraries and Claude Code's `grpc` telemetry export. Switch to the library's REST transport where it has one. WebSockets fail for hosts other than the Anthropic API.

**Forwarded requests fail although `HTTPS_PROXY` points at a corporate egress proxy.** Forwarded session traffic and OAuth 2.0 token requests ignore that variable. Give the Agent Proxy's machine a direct route to the hosts those requests go to, the Anthropic API included.